Pairing a tool's output with Claude's call is done by copying an identifier. In a Messages API tool loop, the call arrives as a `tool_use` block with an `id` such as `toolu_01T1x1fJ34qAmk2tNTrN7Up6`. Your `tool_result` block, which carries the output, repeats that exact value in the field named `tool_use_id`.

```json
{
  "type": "tool_result",
  "tool_use_id": "toolu_01T1x1fJ34qAmk2tNTrN7Up6",
  "content": "Morning fog, then sun. High of 64°F, wind 15 mph."
}
```